# Memo to plugin authors: rejections that are fixed in the package

When our release job calls `POST /v1/organizations/plugins`, the Plugins API endpoint that creates a plugin in a Claude Enterprise organization, some failures come back to you, because the remedy is an edit to the plugin's files. (The API is unavailable to Claude Console organizations and to organizations with HIPAA readiness enabled.)

The request has no field for the plugin's name. The API takes `name`, `display_name`, `description` and `manifest_version` from what you upload, so renaming means changing `name` in the manifest. Release notes differ: the job sends them in the optional `release_notes` field, which allows up to 5,000 characters, and they show in claude.ai's version history and are returned on the version.

| Response | Meaning | Your part |
| --- | --- | --- |
| `413` | The request body is over 200 MB. | Reduce the upload. |
| `400` | One cause is content that breaks the upload requirements. | Correct the package. |
| `409` `plugin_name_taken` | The marketplace already has this name. | See below. |
| `409` `skill_name_taken` | The plugin is headed for the library marketplace, and one of its skills shares a name with an organization skill. | Rename the skill, or have the organization skill removed in claude.ai. |
| `409` without `error_code` | A same-name upload to that marketplace is in progress, or a plugin that the API does not list holds the name. | The job retries with backoff. Rename if the conflict persists beyond a few minutes. |

For `plugin_name_taken`, we first establish whether an earlier attempt of ours was stored, whenever one might have created the plugin. We add a version to the plugin in `details.plugin_id` only when it is the one we intended to update, since another person may have made it. Otherwise, or when `details.plugin_id` is missing, we ask you for a new manifest `name`.